The `citations` array in a Claude API response is attached to individual text content blocks, not to the answer as a whole. With citations enabled on a document, the answer arrives split into several text blocks. Blocks that hold a claim supported by the document carry the array, and connecting text comes without it. The Claude Cookbook's Citations notebook (Python SDK, `claude-sonnet-5-5`) shows both kinds at the start of one answer.

```json
[
  {"type": "text", "text": "According to the letter, "},
  {
    "type": "text",
    "text": "Amazon's total revenue grew 12% year-over-year (\"YoY\") from $514B to $575B in 2023",
    "citations": [
      {
        "type": "page_location",
        "cited_text": "In 2023, Amazon\u2019s total revenue grew 12% year-over-year (\u201cYoY\u201d) from $514B to $575B. ",
        "document_title": "Amazon 2023 Shareholder Letter",
        "start_page_number": 1,
        "end_page_number": 2
      }
    ]
  }
]
```